# Decision guide: which Get External Storage request fits your platform?

Get External Storage, a beta organization endpoint of the Claude API, retrieves one External Storage, meaning a bucket in the organization's own cloud account where Anthropic writes inference data. The path is the same everywhere, but the host, the authentication and sometimes the ID depend on how you reach Claude.

**If you call the Claude API directly,** use `api.anthropic.com`, authenticate with a bearer token, and pass an ID that starts with `estrg_`:

```bash
curl https://api.anthropic.com/v1/organizations/external_storage/$EXTERNAL_STORAGE_ID \
    -H 'anthropic-version: 2026-10-21' \
    -H 'anthropic-beta: efs-2026-10-01' \
    -H "Authorization: Bearer $ANTHROPIC_API_KEY"
```

**If you go through Claude Platform on AWS,** use the regional AWS host, sign the request with AWS SigV4, and name the workspace in a header:

```bash
curl https://aws-external-anthropic.$AWS_REGION.api.aws/v1/organizations/external_storage/$EXTERNAL_STORAGE_ID \
    -H 'anthropic-version: 2026-10-21' \
    -H 'anthropic-beta: efs-2026-10-01' \
    --aws-sigv4 "aws:amz:$AWS_REGION:aws-external-anthropic" \
    --user "$AWS_ACCESS_KEY_ID:$AWS_SECRET_ACCESS_KEY" \
    -H "x-amz-security-token: $AWS_SESSION_TOKEN" \
    -H "anthropic-workspace-id: $ANTHROPIC_AWS_WORKSPACE_ID"
```

**Picking the ID.** Two conditions together switch the identifier from an `estrg_` string to a bucket ARN. The request must go through Claude Platform on AWS, and the storage's `provider_config.type` must be `aws`. When both hold, `external_storage_id` takes the form `arn:<partition>:s3:::<bucket_name>`, and `<partition>` is the partition of the region that the bucket is in. An AWS bucket fetched from `api.anthropic.com` meets only one of the conditions and keeps its `estrg_` ID.

| Question | Claude API directly | Claude Platform on AWS |
|---|---|---|
| Host | `api.anthropic.com` | `aws-external-anthropic.$AWS_REGION.api.aws` |
| Authentication | `Authorization: Bearer` | AWS SigV4 |
| Workspace header in the example | none | `anthropic-workspace-id` |
| ID of an `aws` bucket | `estrg_` string | bucket ARN |